**Staffing Plan: The Human Work Behind Evaluating a Claude Ticket Router**

Evaluating how Claude routes support tickets takes people as well as scripts. Three of the standard criteria for LLM-based routing call for work that someone has to own.

**Raters for explanations.** The explainability score evaluates the quality and relevance of the explanations that Claude gives for its routing decisions, and human raters can supply it by grading each explanation on a scale. If the scale is 1–5, the goal is an average of 4 or higher. Suppose five explanations earn 5, 4, 4, 3 and 5. The average is 4.2, which meets the goal.

**A curator for hard tickets.** Edge case handling is measured on a test set of unusual or complex tickets, which somebody must create. Routing accuracy on that set should be at least 80 percent. The same person can prepare shortened tickets for the prompt efficiency check, which applies where minimizing token count is crucial. There, accuracy is measured with different amounts of context, and the aim is at least 90 percent when the input is only a ticket title and a brief description.

**Reviewers for each language.** If customers write in several languages, routing accuracy has to be measured separately for each one. Non-primary languages should lose no more than 5–10 percent in accuracy. A team whose primary language is English and which also receives tickets in Portuguese and Korean would report three accuracy figures and examine the two gaps.

Assign these roles while you set success criteria with the support team, so that every threshold has a person responsible for measuring it.